**I assumed MCP tunnel tokens last until someone deletes them. Do they expire?**

They do. For a Claude Enterprise MCP tunnel, both kinds of token have a lifetime, which the Owner sets under **Expires in** while creating the token in claude.ai.

The setup token, which lets its holder add or revoke a CA on the tunnel, expires after 1 day unless the Owner selects 7 days. The connect token, which tunnel clients connect with, lasts for the lifetime that the Owner selects at creation. Record the connect token's expiry date when it's created so that you can track it. That is also the moment to copy the token itself, because both kinds are shown once.